Amara leads internal communications at a mid-sized tech company and must draft the announcement for an AI coding rollout. She wants to know what framing has resonated with staff elsewhere.

When Boris Cherny asked in Anthropic's Office Hours interview whether every manager was on board, DoorDash co-founder and CTO Andy Fang pointed to a message about investment. What really landed with people, he said, was that DoorDash was there to invest in them, giving them the token budgets and the tools to play around, explore coding agents and get those agents working well for them. He added that managers in particular started to understand it as they played around with the tools.

Fang did not claim complete success. "I wouldn't say we're perfect by any means," he said, while adding that DoorDash was definitely getting people to go along the curve.